Measure when access allows, and read the code when it does not: that is the order of preference for finding where a Claude API workload spends its tokens. Measuring wins because it yields actual figures at zero token cost, the requests being report reads and not model calls. What decides whether it is possible is a credential for the Usage and Cost Analytics API. The kind required varies with organization type and platform, and an individual account cannot obtain one, which leaves it with a code-based estimate.